Coverage by Get chat messages, the Claude Compliance API endpoint for a chat's full message content, has three gaps once a Claude Enterprise chat continues in a session in the cloud. Files that Claude does not give the user are missing. When Claude delegates work to a subagent, the chat shows the delegation, its result and the files and artifacts involved, but not the subagent's other tool calls. And there is no list of the network connections the session attempts.